On the settings screen of a veterinary-notes app, a badge is supposed to show whether each clinic still pays for its own Claude usage. The badge stays blank because the lookup behind it returns `400`. The developer passed the app's display name where an identifier belongs.

The lookup is the customer status check in Linked billing, part of Claude Platform OAuth, which is a Beta Service. It calls `GET /v1/user_profiles/{id}` for the user profile (`uprof_…`) that represents the clinic. A `400` from this call has two causes: `oauth_app_id` isn't in the form of a client ID, such as `clid_01ABcDeFgHiJkLmNoPqRsTuV`, or the beta header is missing. The developer should send the real client ID and confirm that the beta header is present.

A `404` on the status check means something else: the user profile doesn't exist, so the stored `uprof_…` ID is the thing to verify.